`match`, in a federation rule returned by the Claude API's beta Create Federation Rule endpoint (`POST /v1/organizations/federation_rules`), holds the conditions that a verified JWT must satisfy. It can contain four fields:

```json
"match": {
  "audience": "audience",
  "claims": {"foo": "string"},
  "condition": "condition",
  "subject_prefix": "subject_prefix"
}
```

The values above are placeholders. `claims` maps claim names to strings, and all populated matcher fields must pass for the rule to apply.